**Myths and facts about keeping a hill-climbing history**

Eval hill-climbing means changing a Claude-powered app one step at a time and re-scoring it on a fixed eval, with each round's files kept in a folder `vN/`. Cases are split into train (read while iterating) and test (held out). Several plausible beliefs about the `/claude-api hillclimb` loop turn out to be wrong.

**Myth: re-running only the cases that failed last time is enough.**
Fact: each round applies its change to the real codebase files and then runs every case at the chosen number of repetitions. Because the set is never trimmed, round 7 can be put directly beside round 1 or the baseline.

**Myth: holding out the test set means never saving its transcripts.**
Fact: test transcripts go to disk like all the others, since the report and the final before/after pairs draw on them. The wall between the splits is enforced at hand-off: the Analyze step, which proposes the next change, receives the train files and nothing else.

**Myth: the runner has to maintain the score trajectory.**
Fact: `trajectory/scores.tsv` is rebuilt by the report builder, in both its full and lite versions, from what each run stored in `vN/`. The runner leaves that file alone.

**Myth: if the loop edits a temporary copy, the patch should describe that copy.**
Fact: `vN/change.patch` is cut against the original file at its real source path, never a scratch copy under `.claude/hillclimb/`. The full viewer renders the patch in its diff drawer, reached by clicking a variant row in Summary, and each hunk there should be something a developer can apply directly to the repository.